Omar administers Claude Code for a research lab whose installed version is older than a model the lab just started using. He added the model as a custom row in the `/model` picker, and Claude Code treats it as unknown.

A row in the `modelPicker` setting, which defines the picker's entries, can carry a `behavesAs` string beside its `model`. It requires Claude Code v2.1.257 or later and is meant for an entry whose model is newer than the installed version. Omar sets it to the ID of a model that his version already knows, such as `claude-opus-4-8`:

```json
{
  "modelPicker": {
    "options": [
      { "model": "<new-model-id>", "label": "New model", "behavesAs": "claude-opus-4-8" }
    ]
  }
}
```

Claude Code then applies the known model's capabilities and effort defaults to the entry. The row's label stays the same, and so does the model ID sent in requests.